**Do uploads need a network rule too?**

A school-timetable solver hands its agent a spreadsheet, a store of remembered preferences and a code repository, and it needs no outside connections. The developer wonders which addresses to permit so that these inputs remain reachable.

None are required. In Claude Managed Agents (beta, header `managed-agents-2026-04-01`), a cloud environment configures the sandbox, and `limited` networking with no other fields set allows no hosts. Files, memory stores and GitHub repositories attached to the session stay available regardless. In Python:

```python
environment = client.beta.environments.create(
    name="timetable-solver",
    config={"type": "cloud", "networking": {"type": "limited"}},
)
```

Should a script try to call out anyway, a request on port 80 or 443 that is refused because its host is not allowed receives a 403 response that names the blocked host.